**PDB 5GRJ in the binder-gauntlet PD-L1 reference panel**

PDB 5GRJ, a complex of PD-L1 with the Fv of an approved antibody, supplies one positive control for the binder-gauntlet sample in anthropics/life-sciences. Its heavy and light chains are joined into a single chain in the order VH–linker–VL. The panel labels this entry a positive that "the screen is known to see". It is a construction, and the skill's `backtests.md` §1 says how and why, along with which approved antibodies the screen does not see.